Three things pile up at once in a concert promoter's assistant: Claude has just asked for a seating simulation that takes minutes, an outside lookup in the same response has no answer yet, and a sales forecast from earlier is finally ready. How many messages should the app send?

One. On the Claude Messages API, when `stop_reason` is `tool_use` and a server tool or MCP connector call is unfinished, a single `user` message answers the response's `tool_use` blocks. The simulation's first result can be a running result, which marks the async call as still in progress. The forecast is a late result of an earlier call and can ride in that message too. If Claude also called the wait tool, don't hold that call. Leave out any user text, since only `tool_result` blocks are allowed while the lookup is unfinished.